A newsroom's headline tool keeps a home-made counter estimating how much prioritized Claude API capacity is left this minute, and the estimate drifts. The newsroom holds an existing commitment for Priority Tier, a legacy tier no longer sold.

The API reports these numbers itself. When a request uses `service_tier="auto"` with a model that has a Priority Tier commitment, the response includes six headers:

```text
anthropic-priority-input-tokens-limit: 10000
anthropic-priority-input-tokens-remaining: 9618
anthropic-priority-input-tokens-reset: 2025-01-12T23:11:59Z
anthropic-priority-output-tokens-limit: 10000
anthropic-priority-output-tokens-remaining: 6000
anthropic-priority-output-tokens-reset: 2025-01-12T23:12:21Z
```

Input and output each get a limit, a remaining count and a reset value, and the reset headers hold timestamps. In this example, 9,618 input tokens and 6,000 output tokens remain. The developer can drop the counter and read the two `remaining` headers from each response instead.